For access and security, one Claude marketplace plugin provides `allow_workload_access`, `create_secret`, `create_policy`, and `create_identity`. For bringing resources into being it has `create_workload`, `create_gvc`, `create_domain`, `create_app_files_upload_link`, `add_database`, and `build_image`. Deployment goes through `deploy_app` and `deploy_sandbox`, while removal is the job of `delete_resource`. These tools belong to the Control Plane plugin.